**`POST .../versions` and the steps around it**

`POST /v1/organizations/plugins/{plugin_id}/versions` uploads each new build in a Claude Enterprise Plugins API release pipeline. Record the plugin's `latest_version_id` before sending it. Afterward, check the new version's `content_scan`. A value of `null`, or `completed` with `pass` or `warn`, means the build may be promoted to served version. Any other result means keeping the version's ID and not promoting it in this run. The pipeline continues to the step that sets the served version in both cases.